A hotel concierge bot on Claude Haiku 5.5 keeps a single conversation for a large group booking, and it has now passed 100,000 tokens. The developer's cost spreadsheet no longer matches the usage numbers.

Size is the likely cause. In Anthropic's October 2026 prompt cache test, Claude Haiku 5.5 requests over 100,000 prompt tokens fell under the model's long context prices. On a conversation of about 101,000 tokens with the 5-minute cache, the prompt side of one request cost:

- $0.005 for a cache read of the conversation
- $0.052 for a top-level effort change
- $0.063 for a system prompt edit

The spreadsheet should switch to long context prices above that size. The bot should also stay on the read path where it can: in the same test, a per-message effort change or a mid-conversation system message still read the entire cached conversation.